**Request body for a `static_bearer` vault credential**

A `static_bearer` credential stores a bearer token for an MCP server in a vault of the Claude API's Managed Agents beta. To create one, send `POST /v1/vaults/{vault_id}/credentials` with a JSON body whose `auth` object contains `token`, `mcp_server_url` and `"type": "static_bearer"`. In the body below, `display_name` (a human-readable name) and `metadata` (key-value pairs) sit at the top level beside `auth`.

```json
{
  "auth": {
    "token": "bearer_exampletoken",
    "mcp_server_url": "https://example-server.modelcontextprotocol.io/sse",
    "type": "static_bearer"
  },
  "display_name": "Example credential",
  "metadata": {
    "environment": "production"
  }
}
```